# Worked example: reading `sources.enabled` level by level

An administrator manages a Slack channel for Claude Tag with the `anthropic_beta_claude_tag_slack_channel` resource from the Anthropic Terraform provider, which is in public beta. She wants to know which settings level decides whether Claude is on in the channel. The setting is `enabled`, and the read-only attribute `sources.enabled` reports the level it comes from.

**Step 1: List the possible levels.** There are six, all read-only: `default`, `slack_channel`, `slack_default`, `slack_grid_channel`, `slack_parent_channel` and `slack_workspace`.

**Step 2: Look at the channel level.** Its only attribute is a read-only String holding the channel's identifier, which begins with `slch_`:

```
sources.enabled.slack_channel.slack_channel_id
```

**Step 3: Look at the parent channel level.** The attribute has the same name, type and `slch_` prefix, but here the value identifies the parent channel:

```
sources.enabled.slack_parent_channel.slack_channel_id
```

Because the name and prefix match at both levels, she relies on the level name in the path to know which channel the value refers to.

**Step 4: Expect no identifier at the default levels.** The objects `sources.enabled.default` and `sources.enabled.slack_default` have no documented attributes. Identifiers belong to the channel, grid channel, parent channel and workspace levels.

**Step 5: Repeat for other settings.** Her next question is where the environment for Claude's sessions comes from. The attributes `sources.environment_id` and `sources.guest_policy` share the same six levels, so the paths carry over. For example, `sources.environment_id.slack_parent_channel.slack_channel_id` is again the parent channel's `slch_` identifier.